To be sure she has missed nothing, an engineer on a board-game rules assistant keeps a handwritten spreadsheet of every line that calls Claude from Python. She ticks rows off while upgrading the client library, but she doubts the spreadsheet is complete.

A type checker gives her a second list. Almost every edit needed to move the `anthropic` Python SDK from 0.x to 1.x is mechanical, and `pyright` or `mypy` flags nearly all of them. The order matters: 1.x must be installed in the environment first, and the checker runs afterwards. She then compares its output with her own inventory of call sites.

The output is a cross-check and covers nearly all edits, not every one. She still searches for HTTP mocks and tracing code that patch `httpx`, since 1.x uses `httpx2` and such tools silently stop seeing the SDK's traffic.